While editing the hook settings of a plugin stored inside his team's marketplace repository, a developer leaves a syntax error in the JSON. He would rather learn about it in the pull request than from a colleague whose session crashed.

Two steps of the `validate-plugins` action in anthropics/claude-plugins-community examine the folders that a pull request changed. Step 40 (cli-local) runs `claude plugin validate` on each in-repo plugin folder that the PR touched. Step 41 (aux-files) JSON-parses three auxiliary files in those changed folders: `.mcp.json`, `.lsp.json` and `hooks/hooks.json`.

Step 41 exists because the runtime always probes these files, and a malformed one causes a crash. His broken `hooks/hooks.json` would fail to parse there, so the mistake surfaces in CI. Setting `skip-local-folders` would disable both steps, and it defaults to `false`.